Extended thinking, the deprecated Claude setting that fixes a thinking budget through `budget_tokens`, works on five models: `claude-mythos-preview`, `claude-haiku-4-5-20251001`, `claude-opus-4-6`, `claude-sonnet-4-6` and `claude-opus-4-5-20251101`. Its platform status is stable on the Claude API, Amazon Bedrock, Amazon Bedrock (bedrock-runtime), Claude Platform on AWS, Microsoft Foundry, and Claude Models on Google Cloud in both the Anthropic managed and Google managed forms.